Aisha's company publishes a project-tracking connector in the Connectors Directory. She registered the company's site as a trusted destination, yet the page that her interface opens automatically after a sync finishes still triggers a confirmation prompt in Claude. She wonders whether the registration failed.

Registration is only half of what Claude needs. For a directory connector's MCP App (the connector's interactive interface) to skip the **Open external link** modal, two conditions must both hold. The destination has to be on the connector's allowlist, set in the **Allowed link URIs** field of the directory listing, and each `ui/open-link` request has to come after a real user gesture in the app, such as a button click. Aisha's request fires when the sync ends, with no gesture behind it. Showing a "View results" button and sending the request from its click satisfies both conditions.